Rafael has a working tool setup checked into one repository and is asked to make it the company-wide standard for Claude Code. He expects to learn a new schema first.

He can reuse what he knows. `managed-mcp.json`, the administrator-deployed file that fixes the set of MCP servers, uses the same format as a project `.mcp.json` file. A top-level `mcpServers` object holds one named entry per server:

```json
{
  "mcpServers": {
    "github": {
      "type": "http",
      "url": "https://api.githubcopilot.com/mcp/"
    },
    "company-internal": {
      "type": "stdio",
      "command": "/usr/local/bin/company-mcp-server",
      "args": ["--config", "/etc/company/mcp-config.json"],
      "env": {
        "COMPANY_API_URL": "https://internal.example.com"
      }
    }
  }
}
```

Here the `http` server has a `url`, and the `stdio` server has a `command`, `args` and `env`. Any user on the machine can read the file, so Rafael should keep API keys and other credentials out of `env` blocks.